# How to send a prompt built at send time (Python Agent SDK)

`ClaudeSDKClient.query()` in the Python Agent SDK takes either a string or an async iterable of user message dicts. The iterable form suits prompts that are assembled at the moment of sending, and prompts that include content blocks such as images.

1. Write an async generator, meaning an `async def` function that uses `yield`. Gather the data inside it.
2. Yield a dict with `"type": "user"` and a nested `"message"` that holds `"role": "user"` and the `"content"`.
3. Put everything Claude needs before answering into that one message. Claude Code begins its response when the first yielded message arrives and does not wait for the generator to finish.
4. Call the generator and hand the result to `client.query()`.
5. Read the reply with a `receive_response()` loop, which stops at the `ResultMessage` that closes the response. Every later `query()` call needs a loop of its own.
6. Take the final answer from `message.result` when the message is a `ResultMessage` whose `subtype` is `"success"`.

```python
import asyncio
from claude_agent_sdk import ClaudeSDKClient, ResultMessage


async def message_stream():
    readings = {"Temperature": "25°C", "Humidity": "60%"}
    data = ", ".join(f"{name}: {value}" for name, value in readings.items())
    yield {
        "type": "user",
        "message": {
            "role": "user",
            "content": f"Analyze the following sensor data and describe any patterns you see: {data}",
        },
    }


async def main():
    async with ClaudeSDKClient() as client:
        await client.query(message_stream())
        async for message in client.receive_response():
            if isinstance(message, ResultMessage) and message.subtype == "success":
                print(message.result)


asyncio.run(main())
```

Both sensor readings are joined into a single string before the `yield`, so Claude has the temperature and the humidity together when it starts to answer.